Everlaw, Aurora, TopCounsel, Courtroom5 and Lawve AI are customer-subscription connectors in Anthropic's Claude for Legal. Everlaw brings e-discovery productions, tagged sets and chronologies to `litigation-legal`, and Aurora gives the same plugin clinic-style matter management and calendaring. TopCounsel handles matter routing and the outside counsel panel for `commercial-legal`, `corporate-legal` and `litigation-legal`. Courtroom5 supports a self-represented litigant workflow in `legal-clinic`. Lawve AI provides contract review assist and clause libraries for `legal-builder-hub`.